A silent `stream.text` in the Anthropic Ruby SDK can point to a consumed stream. The helper yields the text pieces of a streamed Claude API response, but it yields nothing once the stream has been read through. One call to look for earlier in the code is `stream.accumulated_message`, which waits for the end of the stream. The two calls on a stream from `client.messages.stream` belong in this order:

```ruby
stream.text.each { |text| print(text) }   # first
message = stream.accumulated_message      # second
```